**Q: Which plugins can get a call past the telemetry gate in Claude Code?**

Claude Code's `telemetry` mod, the built-in plugin that records analytics rows, hooks `telemetry.*` as a gate above its two events, `telemetry.log` and `telemetry.mark`. A `telemetry.log` entry addressed to `collector`, the telemetry collector an operator configured, goes on from any caller. For every other call, the gate looks at who raised it. A caller in the built-in tier, or the engine itself, goes on. So does a row or mark from an official plugin, such as one from an official marketplace. Any other caller is refused. If the gate itself throws an error, the call is refused as well rather than let through.